**My key reads three organizations. How do I narrow remote sessions to one project?**

*Claude Enterprise, Compliance API.*

Pass `project_ids[]`, with the project's `organization_uuid` as the only `organization_ids[]` value, because the request must cover exactly one organization:

```bash
curl --fail-with-body -sS -G \
  "https://api.anthropic.com/v1/compliance/apps/sessions/remote" \
  -H "x-api-key: $ANTHROPIC_COMPLIANCE_ACCESS_KEY" \
  -H "anthropic-version: 2026-10-21" \
  --data-urlencode "organization_ids[]=91012d09-e48b-438e-a489-1bebfd8fa6f9" \
  --data-urlencode "project_ids[]=chan_01Hq7ZkXw3Tn5vB8mRc2LdPy"
```

The filter takes 1–10 IDs, all from projects in the new projects experience. List projects gives you those IDs and shows `is_coordinated` as `true` for them. Together the projects can hold up to 5,000 sessions, and `user_ids[]` can't be in the same request. Violating any of these rules produces a 400.